To see how LinkedIn ads performed over a period, an advertiser can get a recap in plain words that sets spend, leads and website conversions against both the target and the previous period. The same write-up covers what moved the results and identifies the campaigns, ads and audiences behind them. According to its Claude marketplace listing, LinkedIn Ads Skills by PaidSync.ai produces this through the skill `linkedin-results-recap`.